**`claude` exits with status 126 after an npm 12 install**

Sofia, a new hire setting up her laptop, installed Claude Code with npm 12. Typing `claude` produced an error instead of a session, and the team's setup script recorded exit status 126. Her first instinct was to uninstall everything and start over.

The error message is the place to look. Claude Code 2.1.346 (December 11, 2026) improved npm 12 installs for the case where npm skips Claude Code's install script. In that case the error gives the command that fixes the problem, and `claude` exits with status 126.

Sofia reads the error, copies the command that it shows, runs it, and starts `claude` again. The teammate who maintains the setup script can also watch for status 126 and tell people to follow the printed command. This behavior applies from version 2.1.346.